A marathon organizer's C# script asked Claude, in one bulk submission, for a short description of every aid station along the course. The script prints a line when a request worked and a line when it failed, yet a few stations produce no line at all.

Handling only those two outcomes leaves a gap. In the Anthropic C# SDK, each item returned by the Message Batches API has a `Result` property. Alongside `TryPickSucceeded` and `TryPickErrored`, it offers `TryPickCanceled` for requests that were canceled and `TryPickExpired` for requests that expired. Giving each a branch makes those stations visible:

```csharp
await foreach (var item in client.Messages.Batches.ResultsStreaming(batch.ID))
{
    if (item.Result.TryPickSucceeded(out var ok))
        Console.WriteLine($"{item.CustomID}: succeeded");
    else if (item.Result.TryPickErrored(out var failed))
        Console.WriteLine($"{item.CustomID}: {failed.Error.Error.Type.Raw()}");
    else if (item.Result.TryPickCanceled(out var canceled))
        Console.WriteLine($"{item.CustomID}: canceled");
    else if (item.Result.TryPickExpired(out var expired))
        Console.WriteLine($"{item.CustomID}: expired");
}
```

Because results arrive in any order, `item.CustomID` identifies the station.